Only the legal operations channel in Slack needs a contract-intake process that someone already put in the organization's library. Ben, a Claude Tag admin, opens the add dialog and doesn't see it.

To add a plugin (a packaged set of skills) or a skill to one workspace or channel, Ben goes to that place's page, clicks **Add** under **Claude's access**, selects **Plugin** or **Skill**, picks the item, and clicks **Add**. The dialog lists only what is already on the **Skills and plugins** tab.

The rest of the library is searchable from the dialog by an Owner, or by a Claude Tag admin whose custom role sets **Libraries** to **Can view** or **Can manage**. With such a role, Ben enters the item's name in the search box and finds it under **More from your organization's library**.